# What a Claude Skill Is and How Claude Loads It

A Claude Skill is an organized package of instructions, executable code and resources that gives Claude a specialized capability for a particular task. A useful mental picture is an "expertise package": Claude discovers it and loads it dynamically when the work calls for it. Readers who already know tools and MCP (Model Context Protocol) often ask what Skills add. The answer is the level of abstraction. A Skill sits above an individual tool because it bundles instructions, code and resources together.

On disk, a Skill is a directory built around a file named SKILL.md, accompanied by supporting files. The YAML frontmatter of SKILL.md holds the Skill's metadata, which consists of a name of up to 64 characters and a description of up to 1024 characters.

Claude reads that directory in stages, a design called progressive disclosure. It has three tiers:

1. **Metadata.** Claude first sees the Skill's name and description.
2. **Full instructions.** These run under 5k tokens and load once the Skill is relevant.
3. **Linked files.** Additional resources load only if they are needed.

The Claude Cookbook tutorial "Introduction to Claude Skills", published October 14, 2025, applies these ideas to Excel, PowerPoint and PDF generation, teaching developers to create professional documents, analyze data and automate business workflows. The Skills it covers are the same ones behind Claude's file creation capabilities, which let Claude create and edit documents directly in Claude.ai.